**Is setting AllowedCallers enough by itself?**

I added `AllowedCallers: []string{"code_execution_20260120"}` to my custom tool in the Anthropic Go SDK. My understanding was that naming the caller there is the whole setup for programmatic tool calling. Do I need anything else in `Tools`?

**Answer:** One more entry is needed. A tool that sets `AllowedCallers` is declared alongside the code execution tool, which in Go is `CodeExecutionTool20260120Param`. Add it to the same `[]anthropic.ToolUnionParam` slice as its own element:

```go
{OfCodeExecutionTool20260120: &anthropic.CodeExecutionTool20260120Param{}},
```

The struct is passed empty. Your request to the Claude API then carries two tools: the code execution tool through `OfCodeExecutionTool20260120`, and your own `anthropic.ToolParam` through `OfTool`. No beta header is needed for programmatic tool calling.